Suppose an employee wants Claude models from Microsoft Foundry inside the desktop app rather than in the Claude Code CLI. When the company rolled out the app, the employee goes to an administrator, who sets it up for Microsoft Foundry. When the employee installed it personally, they work through the single-machine setup steps and type in Foundry's connection and model values. In both cases, configuring the app is what enables Microsoft Foundry in the Claude Desktop **Code** tab.